**The three conditions inside `is_lost()`**

`is_lost()` returns True for any `5xx` response from `auth.claude.com` that might follow a token refresh that took effect. It is part of Anthropic's Python sample for Claude Platform Linked billing, whose OAuth service is in beta. Only a refusal is exempt, and a refusal needs three marks at once: status `503`, `"type": "error"` at the top level of the JSON body, and a `retry-after` header.

```python
def is_lost(response: httpx2.Response) -> bool:
    if response.status_code < 500:
        return False
    refused = (
        response.status_code == 503
        and error_body(response).get("type") == "error"
        and "retry-after" in response.headers
    )
    return not refused
```

`error_body()` returns the JSON body as a dict, or `{}`.